**Code review: a cached chat request and its usage report (Claude API, Python)**

The code under review follows the Claude Cookbook prompt caching tutorial (August 14, 2024), which used the Anthropic Python SDK with `claude-sonnet-4-5`. `system_message` holds a long book, and `get_turns()` returns the chat history with `cache_control` on the newest user message.

```python
response = client.messages.create(
    model="claude-sonnet-4-5",
    max_tokens=300,
    system=[
        {"type": "text", "text": system_message, "cache_control": {"type": "ephemeral"}},
    ],
    messages=conversation_history.get_turns(),
)
input_tokens = response.usage.input_tokens
output_tokens = response.usage.output_tokens
cache_read = getattr(response.usage, "cache_read_input_tokens", 0)
cache_write = getattr(response.usage, "cache_creation_input_tokens", 0)
total = input_tokens + cache_read
percentage_cached = cache_read / total * 100 if total > 0 else 0
```

**System parameter.** Passing `system` as a list with a text block gives the large prompt a place to carry `cache_control`. This matches the tutorial's approach to caching a system prompt.

**Breakpoints.** Each request contains two blocks marked for caching. The marker on the book in the system message never moves, while the marker on the latest user message shifts every turn.

**Usage fields.** All four values come from the response's `usage` object. `cache_read_input_tokens` counts tokens read from the cache, `cache_creation_input_tokens` counts tokens written to it, and `input_tokens` and `output_tokens` count regular input and output. The two cache fields are fetched through `getattr` with a fallback, as in the tutorial.

**Percentage, with a caveat.** The figure is `cache_read_input_tokens / (input_tokens + cache_read_input_tokens) * 100`, the tutorial's formula. It leaves `cache_creation_input_tokens` out of the total. On the tutorial's first turn, 187,360 tokens were written to the cache, yet the report printed "0.0% of input prompt cached (3 tokens)". Print `cache_write` beside the percentage so that readers of the log can see the written tokens that `total` omits.